Which startup tasks can a founder hand to AI in 2026? One answer names five: writing production code, carrying out market research, synthesizing competitive landscapes, drafting materials for investors and automating operational workflows. This account of what AI can do is Anthropic's, set out in its guide "The Founder's Playbook: Building an AI-Native Startup" on claude.com.